A head of research informatics is asked to brief leadership on AI readiness. His draft covers only servers and data systems, and he suspects that it leaves out things that matter.

The Life Sciences AI Adoption Index, a pre-pilot self-assessment in Anthropic's Enterprise AI Transformation Guide for Life Sciences, gives him a fuller list. It evaluates nine dimensions:

1. Executive commitment
2. Data infrastructure
3. Technical capabilities
4. Regulatory and compliance readiness
5. Change management
6. Cross-functional collaboration
7. AI and ML maturity
8. Validated data and IP governance
9. Budget and resources

His draft addressed data infrastructure and technical capabilities. The index also has him look at leadership, people, regulation, governance and funding. He scores each dimension from 1 to 6 to find the organization's starting point before any pilot begins.